Don't postpone the repair when a Helm rollout of a Claude Enterprise MCP tunnel won't finish: once the old pods restart, they stop serving. Read the status of one of the new pods and match it to a known fix. If the status has no specific fix, ask Kubernetes for the details, correct what it names, and apply the change:

```bash
kubectl -n mcp-tunnel describe pod <pod>
```

The command assumes the install name `mcp-tunnel`. Research preview tunnels qualify from release 3.0.0.